Corrupted output reading `"01xundefined"` came silently from a TypeScript translation at a point where the Python original crashes, and no pre-amendment rule forbade it. The translator responsible was the rule-following one. The kit's run notes state that, left uncaught, this class of bug would have spread through the entire fan-out of translation work. It was caught as the both-wrong result of the Step 2 bakeoff, a comparison of two translators, in Run 1 of the Claude Code Migration Kit.